Ten minutes before a standup, the maintainer of a genealogy-record summarizer generates a results page while 40 of 100 test cases are still running. The newest prompt looks like the winner, and no warning badge appears anywhere.

The missing badge proves nothing. In the claude-api skill's hill-climbing loop (`/claude-api hillclimb`), a report built mid-run scores the unfinished variant on however many cases have landed. How visible that is depends on the builder. The full viewer, `build-report.mjs`, badges the variant as a partial `N/M cases` run. The lite builder, `build-report-lite.mjs`, which this maintainer has, just shows a lower case count for that row, here 60 where the others have 100.

Neither version should be published, because a partial read can show a sign that flips when the batch finishes. The maintainer waits for the runner to exit and rebuilds the report.